A freelancer building a Windows app for music lessons wants his C# code to have one object that starts Zoom's native video library, joins a session and leaves it. The example C++/CLI wrapper in the Zoom plugin's guide "SDK Wrappers and GUI Integration" (Anthropic's knowledge-work-plugins repository) has that shape. It is `ZoomSDKManager`, in the `ZoomVideoSDK::Wrapper` namespace, a singleton reached through a static `Instance` property:

```cpp
public ref class ZoomSDKManager sealed {
public:
    static property ZoomSDKManager^ Instance {
        ZoomSDKManager^ get() { return m_Instance; }
    }

    bool Initialize(String^ sdkDllPath);
    bool JoinSession(String^ sessionName, String^ token, String^ userName);
    void LeaveSession();

private:
    static ZoomSDKManager^ m_Instance = gcnew ZoomSDKManager;
};
```

The single instance is created with `gcnew ZoomSDKManager`. `Initialize` and `JoinSession` return `bool`, and `LeaveSession` returns nothing. From C#, he gets the object with `ZoomSDKManager.Instance`; the guide's WPF example calls `JoinSession` only when `Initialize` returns true.